**Weird one: a user hit our Stop button on a Claude Managed Agents session that had run into its budget cap. The request succeeded, but the button has been spinning ever since.**

Your button is probably waiting for an echo that will never come. `user.interrupt` interrupts an agent while it is running, and the stream normally echoes it back. A session paused at its budget is the exception: the interrupt is accepted, which is why the request succeeded, and then it is ignored. It changes nothing and never appears on the stream.

Track the pause in your client. The session reports it with `session.status_idle`, whose `stop_reason` explains why the agent stopped. While the session is in that state, disable the Stop button or clear the spinner without waiting for the event to return.